Connecting Telegram to Claude Code through a channel (an MCP server that forwards events into your open session, in research preview) begins with getting a bot token. The bot needs two names: a display name, and a username that is unique and finishes with `bot`. You supply both after sending `/newbot` inside Telegram, and you receive the token in return. The account that handles this exchange is BotFather, so open it first and copy the token it gives back.